**Decision Guide: Which Bash Pattern Fits This Setting?**

The plugin-settings skill in Anthropic's plugin-dev toolkit (claude-plugins-official repository) documents patterns for reading `.claude/plugin-name.local.md` files. Three questions pick the right one. Throughout, `$FRONTMATTER` is the YAML text between the file's `---` markers.

**What should happen when the field is missing?** If the script needs a value regardless, substitute a default when the extracted text is empty:

```bash
if [[ -z "$VALUE" ]]; then
  VALUE="default_value"
fi
```

If the script can do without it, treat the field as optional and act only when it is non-empty and not the word `null`:

```bash
if [[ -n "$OPTIONAL" ]] && [[ "$OPTIONAL" != "null" ]]; then
  echo "Optional field: $OPTIONAL"
fi
```

**Are several fields needed?** Read them in one pass. A `while` loop splits each line into a key and a value, sed removes surrounding quotes, and a `case` statement assigns the variables:

```bash
while IFS=': ' read -r key value; do
  value=$(echo "$value" | sed 's/^"\(.*\)"$/\1/')

  case "$key" in
    enabled)
      ENABLED="$value"
      ;;
    mode)
      MODE="$value"
      ;;
  esac
done <<< "$FRONTMATTER"
```

**Is the field a list?** For something like `list: ["item1", "item2", "item3"]`, a simple check can use the substring test `[[ "$LIST" == *"item1"* ]]` on the raw text. Proper list handling calls for JSON: `yq -o json '.list'` converts the field, and `jq -r '.[]' | while read -r item` steps through the entries. That route requires yq, which `brew install yq` installs.